**What an exemption covers, and for whom**

A toy manufacturer's prototyping group uploads huge design files to Claude and keeps hitting the company's checks. The developer is asked to exempt the group and to say exactly what changes.

In a Claude Enterprise organization, Inference hooks can exclude roles under **Who is inspected** once **Limit by role** is on. Excluded members skip the AI security server that otherwise allows or denies their requests. Three conditions apply. The role must be a custom role your organization created, since built-in roles aren't offered. The member must be assigned that role and also be set to **Custom roles**, or inspection continues. And the exclusion applies to the user's interactive sessions.

When **Check files** (beta) is on, the exemption reaches uploads as well: the member's files get no file check, and the organization's file size limit doesn't apply to that member.